The `ai-readiness` skill in Anthropic's anthropics/financial-services repository calls a "replay", running one successful play at multiple companies, the highest-leverage move in a portfolio. Each replay is listed with a lead company that proves it and follower companies that copy it. The skill scans for three kinds. Same sector and same function allows one implementation with two deployments. Same tool at a different company flags fast followers of a working setup, such as invoice processing. Shared vendor leverage means that several portfolio companies buying the same tool becomes a pricing conversation.